**Q: Where do I look to keep an eye on what Claude in Microsoft Foundry is costing us? I expected some separate Anthropic account to top up.**

Look in Azure. When you access Claude in Microsoft Foundry, you pay for usage through the Azure Marketplace, and you manage those costs through your Azure subscription.

The unit you will see is the Claude Consumption Unit, which is the billing unit for Claude usage on Foundry. It applies to the deployment types in which Claude is available in Foundry resources, Global Standard and US Data Zone Standard.

For a team that already tracks its spending by Azure subscription, Claude usage on Foundry is managed in that same place. An active Azure subscription is also a prerequisite for getting started.